# Owner's note: API key requests for Claude Science on Team and Enterprise plans

Members who use Claude Science (beta; not yet available to some Team and Enterprise organizations) can save API keys for sites that appear under **Settings > Capabilities > Credentials**. Several fixes for key problems belong to an Owner on these plans. Three requests are worth recognizing.

**"Our organization doesn't allow API keys for plugins."** The control is the **API keys for plugins** toggle in **Organization settings > Capabilities**. Turn it on to allow them.

**"I saved a key, but Claude ignored it."** Two settings matter, and an Owner controls both. **Allow plugin-listed web requests** needs to be on, and the site should be removed from the allowed websites.

**"The site I need isn't in Credentials."** Sites are listed there through plugins, so the plugin covering the site has to be added or turned on. A plugin update can leave a site waiting to be allowed. Allowing that site falls to an Owner, and so does removing it from the allowed websites.

One version of the third request has no setting behind it. When no plugin lists the site, a key can't be saved for it. Suggest that the member check for a connector, since some services let people sign in that way.

| Member's report | Owner's action |
|---|---|
| Keys not allowed | Turn on **API keys for plugins** |
| Saved key unused | Confirm **Allow plugin-listed web requests** is on; remove the site from allowed websites |
| Site not listed | Allow the waiting site; remove it from allowed websites |